**We run two MCP tunnels in Claude Enterprise, and I mixed up their connect tokens. One tunnel client logs `invalid credential`. After fixing it, should I revoke the token that I misused?**

Only under one condition. A connect token that belongs to another tunnel is one cause of `invalid credential`, and the fix is to replace the connect token on the failing install. The old token isn't on the failing tunnel's page; you'll find it on the page of the tunnel that it belongs to. Before revoking it there, confirm that no install of that other tunnel uses it. If one does, leave the token as it is.